When several admins carry out a security review of their Claude setup, they need somewhere to record each control's current state, accept risks, and flag issues. Claude Enterprise provides one shared workspace for those three tasks, so admins can go through the process together once. The feature is called attestations, and it belongs to the security center, a beta page in Organization settings as of Anthropic's November 5, 2026 announcement.